When a route crosses several regions, a pilot may need to narrow the options by a few practical criteria. Four filters for this are runway length, fuel type, community ratings and capability for instrument flight rules (IFR). All four are offered for cross-region route planning by Airfield Directory, according to the plugin's listing in the Claude marketplace, where it is presented to general aviation pilots.